**Where does Claude ask my code to run a function?**

*I pass `tools` to Claude with the OpenAI Python SDK. Do I have to dig its requests out of the reply text?*

No parsing is needed. Anthropic's OpenAI SDK compatibility layer returns them in `choices[].message.tool_calls`, a fully supported field. Given a `response` from `client.chat.completions.create`, read it like this:

```python
calls = response.choices[0].message.tool_calls
```

Two request-side limits affect what you get. The `strict` field on a tool's function definition is ignored, and strict schema validation requires structured outputs with the native Claude API. Also, on some models, forcing a call by setting `tool_choice` to `"required"` or to a named function returns a 400 error, so use `"auto"` on those models.